Extra work for advanced students has to demand thinking beyond what at-level classmates already do, according to the ELA (English language arts) rules of Anthropic's `k12-lesson-differentiation` skill. Restating the task, swapping only notation or vocabulary, or piling on more of the same all fail, and an extension whose new thinking cannot be named is held back as cosmetic. A single extension is enough when just one meaningful option suits the lesson. Rule R7 calls this screen the above-level extension quality test.